PR Steward, the agent that works on open GitHub pull requests, can ask to dismiss a review, and in an Anthropic-hosted environment Anthropic's service doesn't refuse that request. Limiting who can dismiss reviews is the job of GitHub's branch rules. One example is the **Restrict who can dismiss pull request reviews** option in a classic branch protection rule.